# Questions and answers: Claude Tag, Code Review and Claude Code on the web in the 2.1.359 release

The Claude Code 2.1.359 release (January 5, 2027) included changes to products that people use in Slack and in the browser.

**Claude asked me a question in Slack and showed buttons. What if none of them fits?**
Choose Other. Claude Tag added answer buttons to some of Claude's questions in Slack, and picking Other makes Claude ask what you'd like instead. Not every question comes with buttons.

**Can access to Claude in Slack be restricted before launch?**
Yes. The launch step of Claude Tag setup for Slack gained a choice named "Who can tag Claude". It lets Owners limit who can use Claude before it goes live.

**My new cloud session was refused access to its GitHub repository. Where do I begin?**
Claude Code on the web added a "See how to fix" button for the case where GitHub refuses a new cloud session access to its repository. Clicking it opens a check of your GitHub access in settings.

**Where can I see what Code Review cost each day?**
Look at the cost card on the Code Review analytics page. The release added a chart there of billed cost per day.

**Does that chart show why the reviews ran?**
It splits each day's billed cost by what started each review, so you can compare how much spending came from each kind of trigger.